The founder of a small bookkeeping app is deciding whether to make her product reachable from inside Claude. Before committing a developer, she asks how many other applications are already listed and whether people use them.

Anthropic published figures on July 28, 2026. As of that date, Claude listed over 950 MCP servers in its connectors directory, used by millions of people every day, according to Anthropic. An MCP server is built on the Model Context Protocol (MCP), the open standard for connecting AI agents to applications.

The count is a snapshot from the day the MCP 2026-07-28 spec went live. If she goes ahead, developers can submit an MCP server to Claude's connectors directory, and connectors published there get a dashboard showing how they perform across Claude product surfaces.